**Our backend is .NET and we want Claude billed through AWS Marketplace. What do I add to a C# project?**

Claude Platform on AWS fits that need: Anthropic operates it, billing runs through AWS Marketplace, and access is controlled with AWS IAM. For C#, add the `Anthropic.Aws` package:

```bash
dotnet add package Anthropic.Aws
```

Create the client with `AnthropicAwsClient`:

```csharp
var client = new AnthropicAwsClient();
```

Called with no arguments like this, it needs `AWS_REGION` and `ANTHROPIC_AWS_WORKSPACE_ID` in the environment. They give the AWS region and the Claude workspace that requests are routed to, and there is no default for either. After that, use it like the regular Anthropic client, with bare model IDs such as `claude-opus-5-6`.